**The stream in `stream_voice_assistant_websocket.py` keeps timing out or cutting off. What should I look at?**

For connection errors, timeouts or stream interruptions in that voice assistant script, the ElevenLabs <> Claude cookbook lists four checks. Confirm that your internet connection is stable. Verify that your firewall isn't blocking WebSocket connections, which use port 443. Try turning off any VPN or proxy temporarily. Finally, make sure you aren't exceeding API rate limits; your usage is shown in the ElevenLabs dashboard.

If the trouble continues after those checks, the cookbook points to the ElevenLabs Status page at status.elevenlabs.io for service updates.